The Taskaid connector, which links Claude to the Taskaid workspace for task management and day planning, has no tool that deletes anything. Its Claude marketplace listing adds a caution to that statement: a save can replace a note or the plan for a day. The lack of a delete tool therefore does not mean that existing notes and day plans always stay as they were.